Analytics chat, the Enterprise plan tool for asking Claude about organization usage, keeps context within a conversation. Follow-ups can therefore build on the previous result in three ways. You can refine it ("what about just last week?"), drill in ("break that down by product"), or pivot to a related metric. None of these requires starting over.